**Q: I'm pretty new to hooking AI up to our finance software. We use Monk, and a colleague said there's a plugin for it in the Claude marketplace. What would it actually let me do day to day?**

According to its listing in the Claude marketplace, the Monk MCP server lets AI assistants connect directly to your Monk instance so that you can get work done with natural language. The server is the link between the assistant and the Monk Finance Platform, and you state what you need in ordinary words. The listing gives two examples of that work, checking balances and verifying collections, and follows them with "and more," so the two are illustrations rather than a full list.